An Enterprise Frontier Safeguards (EFS, in beta) customer-owned bucket, meaning a bucket in the customer's own cloud account, can receive three categories of data. Sealed Safety Data is prompts, responses, and model reasoning encrypted in Anthropic's format. A Transcript is a readable copy of a prompt and response. Safety Correspondence covers Safety Cases, Safety Notices, and the customer's Safety Case Responses.